Gwen, a florist, is reordering vases she last bought four months ago, along with a ribbon she has never purchased. She is unsure what figures belong in the cost column.

The inventory-planner skill in Anthropic's Small Business plugin tells Claude to put the last known price for each item on the purchase order and to say when that price is from. According to the skill, a price from four months ago is fine to work with. The trouble comes from presenting a price as current when it is not, which sets up a variance argument later, a dispute over the gap between the ordered price and the billed one.

Gwen's vases therefore carry the old price with its date. For the ribbon no price is known, so Claude is to leave the field blank rather than guess, and the vendor will price it.